**The `dreaming-2026-04-21` beta header value**

`dreaming-2026-04-21` is the value that requests to the Claude API's Create a Dream endpoint (`POST /v1/dreams`) must carry in the `anthropic-beta` header, because the endpoint is in beta. A dream is an asynchronous job that reorganizes a memory store using past sessions. Two more headers are accepted and optional: `anthropic-version` and `anthropic-workspace-id`. In a curl command, the beta header is written like this:

```bash
-H 'anthropic-beta: dreaming-2026-04-21'
```